Whether an image includes `pymongo` tells apart the two Docker setups left after the Claude Managed Agents self-hosted sandboxes examples moved to claude-quickstarts. The quickstart's `docker/` is general-purpose and does not have it. The old cookbook `docker/` image did, because the MongoDB Atlas cookbook was the reason for bundling it. That image remained in claude-cookbooks, relocated beside the notebook's other support code at `mongodb_on_cma/self_hosted_sandbox/`.